**Answers that point back to the manual**

Referees using an amateur soccer league's rules app don't trust a bare answer; they want it tied to the rulebook. The developer has been adding "please say where you found this" to every prompt.

Claude Platform has a switch for citations. The rulebook is stored with the Files API, and in the Messages API request it appears as a `document` content block holding its `file_id`. Adding `"citations": {"enabled": True}` to that same block enables citations for the document. In Python:

```python
response = client.messages.create(
    model="claude-opus-5-6",
    max_tokens=16000,
    messages=[{
        "role": "user",
        "content": [
            {"type": "text", "text": "When is a throw-in retaken?"},
            {
                "type": "document",
                "source": {"type": "file", "file_id": uploaded.id},
                "citations": {"enabled": True}
            }
        ]
    }],
)
```

The `uploaded.id` value comes from the earlier `client.files.upload()` call. The `citations` field is optional, and it belongs on the document block beside `source`.